"How long until we know which molecules cause the damage?" an investor asks a startup founder developing engineered microbes. The founder has no answer and is unsure how serious that gap is.

One worked example in the risk assessment skill of Anthropic's bio-research plugin addresses this gap. It concerns a bacterial therapy for chronic kidney disease. The high-risk assumption identified is "Key uremic toxins leading to effects can be determined," scored at risk 4 on a scale where 1 means very likely and 5 means very unlikely, with an unknown timeline. The skill names the problem as a critical assumption with an unclear path to resolution.

For the founder, the example shows that a critical step with no estimate for when it can be tested counts as a problem in its own right and needs a mitigation plan.